The head of operations at a call center wants frontline agents limited to a few Claude models and starting each conversation on the same one, while analysts keep wider choice. On a Claude Enterprise plan, the Models tab of a custom role covers this.

An admin goes to Organization settings > Roles, opens or adds a role, and selects the Models tab next to Connectors. The tab controls which Claude models the role can use, caps the maximum effort level per model, and sets the model new conversations start on. Configuring it is optional. A new role left untouched can use every model enabled at the organization level, at any effort level, and starts on the organization default model. The admin therefore configures the agents' role and leaves the analysts' tab alone. Enforcement should be verified after members have been migrated to "Custom" roles.